Runlayer Agents is the agent-building capability of Runlayer, the Claude-powered AI security and enablement platform listed in the Claude Marketplace. A user describes the agent in a natural language prompt, and the result is what Runlayer calls a governed agent. As part of the process, Runlayer suggests the best model and the best harness for that agent.